**We have an old telemetry destination to retire. What lets me run a test on it and then remove it?**

Those are two separate IAM actions on Claude Platform on AWS. `TestAccountTelemetryDestination` authorizes `POST /v1/organizations/telemetry_destinations/{id}/test`, and `DeleteAccountTelemetryDestination` authorizes `DELETE /v1/organizations/telemetry_destinations/{id}`. A statement granting the pair:

```json
{
  "Effect": "Allow",
  "Action": [
    "aws-external-anthropic:TestAccountTelemetryDestination",
    "aws-external-anthropic:DeleteAccountTelemetryDestination"
  ],
  "Resource": "*"
}
```

Each of them is account-scoped. A workspace ARN in `Resource` has no effect on either one, even if the destination you're retiring served a single workspace, so the wildcard is the value to use.